**The `debug` command**

`/claude-for-msft-365-install:debug` diagnoses deployment issues with Claude for M365, the Claude Office add-ins, on third-party platforms. It covers stale config after a manifest update, connection failures, an add-in that does not appear, and sign-in or admin-consent loops. The command triages from the symptom, reads the "Copy error details" paste from the add-in's connection-failed screen, and explains how each connection path works. It ships in the `claude-for-msft-365-install` plugin.